To turn a batch inventory job into a serverless function, a retail chain in a sample scenario gave Claude Code one instruction pointing at a path and specifying a language: "Convert the batch job in /inventory/daily_reconciliation to a serverless function written in Python3." The scenario says the chain transformed cron-based automation into real-time updates by prompting this way. The wording is quoted under platform modernization in Anthropic's Code Modernization Playbook.